An agricultural-sensor company keeps a workspace called Field Trials, and its developer's `org:admin` OAuth token is bound to it. She expected the token to see that workspace only, yet it manages other workspaces without trouble. Then her script reaches `/v1/organizations/webhooks` and cannot use it.

Both results follow the Admin API's rules. On these endpoints an `org:admin` token isn't confined to the workspace it's bound to. The organization webhooks endpoints are the exception: a token bound to any workspace other than the Default Workspace can't use them, and Field Trials is such a workspace.

Three credentials do work for organization webhooks:

- an Admin API key (`sk-ant-admin...`)
- a token bound to the Default Workspace
- a token bound to no workspace, obtained by logging in with the `ant` CLI under a new profile with `--scope "org:admin"`, no other scope, and `--base-url https://api.anthropic.com`